**Q: Which Google Cloud project should Messages API calls come from when the end customer owns the EFS bucket and key?**

Use a project that your Anthropic account team sets up for that purpose, and never the one where your platform saved its own bucket. For Enterprise Frontier Safeguards (EFS, in beta) on Claude Models on Google Cloud (Google managed), the projects sending that end customer's requests have two requirements: they have no EFS bucket set, and no other organization uses them for EFS.

Breaking these rules has two possible outcomes. The requests might fail, or the end customer's data might never reach their bucket. The customer's key and bucket themselves are set on their user profile with the data controls API, which is in beta.